**A stderr warning that one model "cannot advise" another**

A non-interactive Claude Code run may print `"<advisor>" cannot advise "<main model>" (the advisor must be at least as capable as the main model). The advisor will not be used for the main model.` on stderr and then proceed. The run continues because a mismatched advisor doesn't stop the launch; the main model works without it. Interactive sessions record the same text only in the debug log. The stderr output comes from launching with `--advisor` in non-interactive mode, in a run that is not a background session, with an advisor that ranks below the main model.